**Admin runbook: managing Anthropic Human Review across many workspaces**

Use this runbook when an organization on Claude Platform wants consistent control over Anthropic Human Review, the process in which approved Anthropic reviewers can examine findings from automated safety monitoring.

**1. Get access.** An eligible enterprise organization accepts the terms on the Programs page in the Claude Console (platform.claude.com/settings/programs). Acceptance grants two things: Enterprise Data Controls, for turning review off on Anthropic-managed storage, and Enterprise Frontier Safeguards (EFS), for bringing your own storage and doing your own review.

**2. Note the status and terms.** Enterprise Data Controls is a beta on Claude Platform. Your agreement with Anthropic governs its availability; examples are the Internal use only terms, the Commercial Terms of Service, and the Service Specific Terms.

**3. Confirm the platform.** On Claude Platform on AWS and on Claude Models on Google Cloud (Anthropic managed), review can be turned off only by using EFS.

**4. Change a single workspace.** Sign in as an Organization Admin, open the Data retention page (platform.claude.com/data-controls/retention), and configure the setting for that workspace. Check the workspace's workloads first, since turning review off limits some features, among them App Attest and Claude Managed Agents.

**5. Allow for the delay.** Up to 2 hours can pass before a change applies, so don't assume that the new setting is in force immediately after you make it.

**6. Cover future workspaces.** On the same Data retention page, set a workspace policy to enforce your Anthropic Human Review settings across the organization's new workspaces.